A parcel-locker company's FAQ responder logs in to Claude without trouble from Azure Kubernetes Service (AKS), yet a new report job on an Azure VM in the same tenant gets `401`. Token lifetime is a likely cause. In Workload Identity Federation (WIF), the issuer record's `max_jwt_lifetime_seconds` caps the accepted span between a token's `iat` and `exp`.

By default, the `client_credentials` tokens that AKS pods obtain last a random 60 to 90 minutes, which fits the `7500` set by the **Connect workload** wizard. A tenant token-lifetime policy or Continuous Access Evaluation can extend that. Managed identity tokens, as on the VM, span up to 24 hours, so `7500` and the 1-hour default both reject them.

Edit the issuer on the **Issuers** tab of the Claude Console's Workload identity page, or through the Admin API, and set `86400`, which covers both paths. A leaked Entra token then stays exchangeable longer; disable the federation rule if one leaks.